Seven phases take a feature from a first description to a closing report. Discovery opens the sequence, followed by codebase exploration, clarifying questions and architecture design. Implementation comes fifth, quality review sixth, and a final summary ends the process. This is the workflow of the Claude marketplace plugin named Feature Dev.